In an audit, an unfinished 8D report does far less damage than one that appears to show verification that never took place. An 8D whose D6 (Implement and verify) has been drafted rather than filled from an actual outcome amounts to a false verification record. That warning comes from the reference on candidates and the 8D in the root-cause-capa skill, part of the Claude for Manufacturing plugin.